**Sending an MCP tool's image to Claude in TypeScript**

When a Model Context Protocol (MCP) tool returns a JPEG, PNG, GIF or WebP image, MCP's TypeScript client tutorial (SDK 2.0.0 or higher) forwards it to Claude as a Messages API image block. The block has `type: "image"` and a base64 `source` object, whose `media_type` comes from the MCP block's `mimeType` and whose `data` comes from `block.data`. Images of any other type are not converted this way, since the Messages API accepts only these four. The check uses this set:

```typescript
const SUPPORTED_IMAGE_TYPES = new Set<string>([
  "image/jpeg",
  "image/png",
  "image/gif",
  "image/webp",
] satisfies ImageMediaType[]);
```